**Q: Just installed skills from the Fastly Agent Toolkit. What should I try asking?**

Fastly's listing in the Claude plugin marketplace offers five prompts to start from. For VCL code, try "Lint my VCL files and fix any errors" or "Transpile my XVCL files to VCL and test them with Falco", where XVCL is a VCL transpiler and Falco is a VCL linting and testing tool. To run a Compute app locally, the suggestion is "Set up a local Viceroy dev server for this Compute app". Two prompts concern service setup: "Configure a new Fastly service with caching and WAF rules" and "Help me set up logging endpoints and purge strategies for this Fastly service". Installed skills activate automatically based on context.